**Q: Passport & ID Photo plugin: white background only, right? And what resolution?**

White is one of two choices. The listing for the Passport & ID Photo plugin in the Claude marketplace says that the photo gets a plain white or light grey background. The resolution is 300 dpi (dots per inch). Besides setting the background, the plugin crops the picture and sizes it to the passport or ID format you choose, such as the US, Canada or Japan format. The result is a photo taken from your MegaScenes library, placed on plain white or light grey, and cropped and sized to that format at 300 dpi.